An employee tags a standalone chat with a cost code, yet its usage shows no tag value in the API report, while the claude.ai spend by project or tag page takes such tags into its totals. The chat belongs to no claude.ai project, and only a project's own tags count in this report. If chat and session tags matter, use the separate option that includes them in a report. The report with the project-only rule is the Usage and Cost Analytics API's beta report by project tag for Claude Enterprise.